**What finance and security keep after leaving Bedrock**

An engineer at a freight logistics company proposes moving its shipment-tracking assistant from Amazon Bedrock to Claude Platform on AWS, the Anthropic-operated platform reached through an AWS account. Finance asks whether a new vendor will send the bills and whether the spending still draws down the company's AWS commitment. Security asks whether signed AWS requests still work.

Three things stay the same. AWS IAM with SigV4, the AWS request-signing scheme, remains an authentication method. AWS remains the invoicing party. AWS commitment retirement also carries on as before.

One billing detail does change: the billing channel moves from native AWS service to AWS Marketplace. Finance still receives invoices from AWS, but the charges come through Marketplace. On the signing side, SigV4 continues while the service name becomes `aws-external-anthropic`, replacing `bedrock-mantle` or `bedrock`.